While writing a room booking MCP server in Python, Aiko needs two things: a way to label a tool as read-only, and a way to report that a call failed. She knows the class names but has been guessing at which modules they live in.

In version 2 of the MCP Python SDK, the two classes come from different modules:

```python
from mcp.server.mcpserver.exceptions import ToolError
from mcp.types import ToolAnnotations
```

`ToolAnnotations` is passed to the tool decorator, as in `@mcp.tool(annotations=ToolAnnotations(read_only_hint=True))` for a tool that only reads data. `ToolError` is the exception a tool raises to mark its result as failed. A message returned as a plain string would come back as a successful result, so Aiko raises `ToolError` for failures. She puts both imports at the top of `server.py`.